A ticketing platform for live music copies every container image into its own registry. An engineer who is linking Claude to the venue seating service runs the signature check against that copy and sees `no signatures found`.

When cosign prints this error while verifying a Claude Enterprise MCP tunnel release, three things need checking:

1. cosign is version 3 or later.
2. The address is the public one on `us-docker.pkg.dev`.
3. The digest matches the published MCP tunnel releases.

The company's registry address fails the second check, so the engineer switches to the public address, confirms the other two points, and verifies again.

If `no signatures found` remains after all three checks, the next step is to contact the Anthropic account team. The same holds for any error other than this one or `tuf refresh failed`. A chart or image that fails verification must not be installed or run.